The feedback you give Claude during a content task in Claude Cowork can carry over to future runs. A short conversation is enough to capture your standards, either as a new skill of your own or as edits to an existing plugin skill. For on-brand content, the skill to edit is /draft-content from the Marketing plugin, and this prompt starts the process:

```
Make what we've done in this task so far into a skill, or edit the /draft-content skill with my feedback.
```